**Q: I picked something in Claude Code's `/artifacts` list and hit Enter expecting my browser to open, but no tab appeared. Is it broken?**

Probably not. In the `/artifacts` list, which shows the live claude.ai pages (artifacts) you own or that were shared with you, `Enter` does one of two things. If the selected artifact is already attached to the current session, `Enter` opens it in your browser. If it isn't attached, `Enter` attaches it instead, which is likely what happened to you.

When all you want is to view the page, press `o`, which opens the selected artifact in your browser. To grab the address for pasting elsewhere, press `c` to copy its link.